A warehouse inventory assistant works on the developer's laptop, but in its new container the Python client raises an error when it tries to use the Messages API. The Google credentials and project are fine. The container's environment was copied over incompletely.

The beta SDK client for Claude Models on Google Cloud (Anthropic managed), `AnthropicGoogleCloud`, reads the workspace ID from `ANTHROPIC_GOOGLE_CLOUD_WORKSPACE_ID`. For routes that need a workspace, it raises an error when the ID is unset, unless the base URL is set. Adding the variable addresses that case:

```bash
export ANTHROPIC_GOOGLE_CLOUD_WORKSPACE_ID="wrkspc_01AbCdEf23GhIj"
```

The ID is in the Claude Console under **Settings > Workspaces**. The base URL has its own variable, `ANTHROPIC_GOOGLE_CLOUD_BASE_URL`. When that is unset, the client derives the base URL from the project, location and workspace ID, so the container doesn't have to spell out the address.